**My understanding is that if Claude's JSON doesn't fit my schema, the call is free. Can someone confirm?**

That isn't something to rely on. With structured outputs on the Claude API, where you send a schema in `output_config.format` and Claude returns JSON that follows it, you might be billed even in the rare case when Claude isn't able to match your schema. A failed match doesn't guarantee a request at no charge, so a cost estimate shouldn't treat those requests as free.

Mismatches are uncommon, and on models later than Claude 5.5 a stop reason (the response's indication of why it ended) can tell you when one has happened. Check the stop reason before parsing the JSON.